# Questions an organization Owner asks about Claude Approvals classifier billing

Claude Approvals is in public beta for organizations on Team and Enterprise plans. Its classifiers answer questions about a pull request, and approval rules can depend on those answers.

**Where do the charges land?**
They come out of your organization's usage credits. A run that calls a model is billed by tokens.

**Are the built-in classifiers charged?**
Yes. `claude/code_review` is billed as Code Review, and `claude/diff` is billed for each answer that calls a model.

**What about a classifier our team defined?**
A custom classifier, named `repo/<name>`, is billed for each run.

**We're only trying it in observe mode. Is that free?**
No. Runs in observe mode count, and so do runs of a custom classifier listed under `advisory`.

**Do we pay when a run returns nothing?**
A custom classifier's run is billed even when it ends with no answer. Following an error, Approvals can also start the run again without being asked, possibly several times, and every one of those runs is charged.

**Can I set a monthly ceiling?**
Open **Organization settings > Usage** at claude.ai/admin-settings/usage and set a spend limit for classifier runs. Doing so takes an Owner role.

**What else lowers the cost of a custom classifier?**
The monthly spend limit is one of four options. The other three concern the classifier's files: cap a single run with `budget` in `def.yml`, choose a lower-cost `model` there, or start fewer runs by merging edits to `def.yml` and `prompt.md` together.